Some procedures apply to a single area of a repository, such as the API package of a monorepo, and are of no use elsewhere. Claude should have them when they are relevant and leave them unloaded otherwise. Claude Code handles this with per-directory skills, stored inside the area they describe, for example in `packages/api/.claude/skills/`.